**Copy-paste template: stream a request, end up with the full answer**

*No live printing needed. I want to stream from the Claude API in Go and hold the complete response at the end. Whole pattern, please.*

Five steps cover it in the Go SDK: open the stream, defer its close, start an empty message, accumulate every event into that message, and check the stream's error.

```go
stream := client.Messages.NewStreaming(ctx, params)
defer stream.Close()
message := anthropic.Message{}
for stream.Next() {
    if err := message.Accumulate(stream.Current()); err != nil { log.Fatal(err) }
}
if err := stream.Err(); err != nil { log.Fatal(err) }
// message.Content now has the complete response
```

In this code, `params` is your `anthropic.MessageNewParams` request and `ctx` is your context. Two errors are checked: the one from `Accumulate` inside the loop and the one from `stream.Err()` after it. Read the full response from `message.Content` once both have passed.